`programs.cyber.status` in a Claude API user profile reads `active` in two cases: at least one Cyber Verification Program tier is `active`, or the profile has the program's access to earlier models. Earlier-model access is not a tier, so a profile holding it alone looks like this:

```json
"cyber": {
  "requirements": null,
  "status": "active",
  "tiers": {
    "a": { "status": "inactive" },
    "b": { "status": "inactive" },
    "c": { "status": "inactive" }
  }
}
```

On a response that does not report tiers, the same profile shows `tiers` as `{}`. `programs` is absent under `user-profiles-2026-09-04` and earlier beta headers.